`secret_name` on an environment variable credential and `mcp_server_url` on an MCP credential follow two rules in a Claude Managed Agents vault (beta). First, the value has to be unique among that vault's active credentials, and an attempt to create a duplicate gets a 409. Second, the value is immutable once set. Renaming a variable or pointing at a different MCP server means archiving the existing credential and creating a fresh one with the new key.